For each trip, a freight broker's agent requests rates from several carriers. The TypeScript client works through them one after another, and a brief network fault while returning a rate kills the whole run.

Anthropic's reference custom tool loop for Claude Managed Agents (`@anthropic-ai/sdk` 1.19.0 or later) addresses both symptoms. It answers tool calls side by side, and it retries a send that fails. Its sessions client starts with SDK retries raised:

```typescript
const sessions = client.withOptions({ maxRetries: 10 }).beta.sessions;
```

On top of that, its `send` helper waits 10 seconds and tries again after an API error with status 408, 409, 429, or 500 and above; an API error without a status counts as 500. Statuses 401 and 403 are thrown. Other statuses below 500 are logged and the event is dropped, since a retry can't change the answer, as when the session was archived.